A developer maintains an in-house login server that several AI tools rely on through the Model Context Protocol (MCP). She wants each authorization response to say which server issued it, but she worries that changing the response will disturb fields that clients already read.

SEP-2468, a Final Standards Track MCP proposal created 2026-03-25, covers this with the `iss` (issuer) parameter from RFC 9207. It describes `iss` as additive on the wire: existing fields stay as they are. Her server SHOULD include it in authorization responses, errors too, and then MUST set `authorization_response_iss_parameter_supported: true` in its metadata. The value must exactly match the advertised issuer identifier and be an `https` URL without query or fragment. Once she advertises support, hosts that don't yet pass `iss` to their SDK will have flows rejected. The SEP is a historical record; the current MCP specification is authoritative.